HTTP status 400 and HTTP status 409 divide four of the errors in the Claude API's beta External Storage endpoints (`/v1/organizations/external_storage`). A failed verification and an unavailable region both produce a 400, under the codes `storage_verification_failed` and `unsupported_region`. A 409 appears when the bucket already has an undeleted registration in the organization or when a concurrent request altered the storage setting; those cases carry the codes `storage_already_registered` and `storage_changed_concurrently`.